**A passing check that tested nothing**

A green result from the Claude Agent SDK's TypeScript `SessionStore` conformance suite doesn't always mean that code was exercised. When an adapter leaves out an optional method, the checks for that method report success while verifying nothing. The three example adapters, for S3, Redis and Postgres, show this case: each one omits the optional `listSessionSummaries` method, so a copy of any of them comes without it.